**Two meanings of a missing tag value**

A missing tag value in a Usage and Cost Analytics API report can mean that the usage has no project, or that it has a project that was untagged at the time. Grouping by both project and project tag, a beta option under the header `analytics-usage-cost-2026-08-24`, keeps the two apart. Both kinds of row are expected.

In the first kind the project ID is missing, and the tag value is missing with it. Such rows gather, among other things, usage outside a project, usage from products that record no project, most usage from before the organization had reporting by project, and some usage that had no project assigned when it occurred although its session has one. A tag on the chat or session doesn't move usage outside a project out of these rows.

In the second kind the project ID is present. The project had no value for that tag when the usage occurred, as happens with an upgraded project whose tags weren't copied. After a recent tag change a project may still show the previous value or none, and the step to take is to check the report again later.

To list only rows without a tag value, filter for usage with no value.

A report in which every row seems untagged points to other causes. Unless the request groups by a tag, `tags` (`Tags` in C# and Go) is `null` throughout, shown as `None` in Python, `nil` in Ruby and Go, and `Optional.empty()` in Java. Reading the value with a spelling other than the stored tag key, the one that rows show, has the same appearance. Reports that include chat and session tags treat a `null` `tags.claude_apps` value as a separate case.